Pinned MCP tool lists are a beta feature to adopt if you use the MCP (Model Context Protocol) connector and are moving Messages API code to Claude Opus 5.6. The step covers migrations from Claude Opus 5.5, 5, 4.8, 4.7, 4.6, 4.5, 4.1, Claude Sonnet 5.5, and Claude Sonnet 5. The same starting models share a second MCP task, which is to rename any MCP server that the API rejects.